A reviewer is asked to sign off on the gateway that a colleague built for the team's Claude Code runners. She finds it running as root beside another service, with a copy of its key on a shared drive.

Neither finding matches a finished setup of the Claude Code self-hosted Agent Proxy (public beta). The proxy must run alone on its own VM or pod, under a non-root account, and must pass its `doctor` check. In a pod, the update-host line of `doctor` is the one line that doesn't have to pass. The Agent Proxy key belongs only in the place where the proxy reads it, so the shared copy has to go. She should also confirm that the certificate authorities (CAs) created for the proxy are used by the proxy alone.